The `sdk_host.` prefix marks the attribute keys that Claude Desktop supplies on Claude Code's `claude_code.host.mobile_simulator.action` OpenTelemetry event (v2.1.213 or later), which records iOS Simulator actions. Every one of these attributes has a string value, and they are sent whether or not `OTEL_LOG_TOOL_DETAILS` is set. That variable affects a different record. With it set to `1`, the separate tool result event includes the tool's arguments, such as typed text and unredacted URLs:

```bash
export OTEL_LOG_TOOL_DETAILS=1
```